Ravi Soin, Chief Information & Security Officer at Smartsheet, the work management platform company, credited Amazon Bedrock with letting Claude fit the company's governance. In Anthropic's customer story on Smartsheet, he said: "Routing through Amazon Bedrock meant Claude inherited our existing controls: auditability, data residency, and the access policy as code our enterprise customers already rely on." By Soin's account, that inheritance made a company-wide rollout something Smartsheet could stand behind. The company deployed Claude to customers, engineers and all employees in early 2026.